# Thinking Support in the `anthropic_models` Data Source

The Anthropic Terraform provider, which is in public beta, manages an Anthropic organization and its Claude Managed Agents resources as code. Its `anthropic_models` data source returns a list called `items`, with one entry per model, and each entry carries a `capabilities` object that maps capability names to their support details. The part of that object concerned with thinking is `items.capabilities.thinking`.

## Two attributes at the top

The `thinking` object has two attributes, and both are read-only. The first is `supported`, a Boolean that says whether the model supports the capability. The second is `types`, which holds the thinking type configurations that the model supports.

## Four types below it

Inside `items.capabilities.thinking.types` there are four nested attributes, one for each thinking type: `adaptive`, `between_tools`, `disabled` and `enabled`. Every one of them contains a single read-only Boolean named `supported`, so the full path to a flag looks like `items.capabilities.thinking.types.enabled.supported`.

## Who sets the amount of thinking

Two of the four types differ in who controls how much thinking happens.

With type 'adaptive', the model makes the choice: it decides whether to think and how much to think. The `adaptive` attribute reports whether a model accepts that type.

With type 'enabled', the caller makes the choice. This is extended thinking with a `budget_tokens` value that the caller sets, and the `enabled` attribute reports whether a model accepts it.

Each of these two types has its own `supported` flag, so a configuration reads `types.adaptive.supported` and `types.enabled.supported` separately for a given model.